**Getting one specific version of an Artifact**

A client that needs the content of a particular Artifact version from the Claude Compliance API should expect a chunked stream with no `Content-Length` on the response. The content itself is the response body. The request identifies both the Artifact and the version in its path, and the endpoint is called Download Code Artifact Version Content:

```
GET /v1/compliance/apps/code/artifacts/{artifact_id}/versions/{version_id}
```